A language-tutoring app refines its tutor's instructions often, and the developer wants each new lesson to pick up the newest setup. He has been planning a small config file that tracks the current revision number.

Claude Managed Agents (beta) makes that file unnecessary. Agents are versioned resources, and a session, meaning an agent instance within an environment, uses the latest agent version when the agent ID is passed as a plain string. Creating one requires two IDs: the agent's and the environment's. With the Python SDK:

```python
session = client.beta.sessions.create(
    agent=agent.id,
    environment_id=environment.id,
)
```

Both `agent` and `environment` are created separately beforehand. Because `agent.id` is a string, every lesson started through this call begins on whichever agent version is latest at creation time.